After receiving an unhelpful answer from Claude, such as one that turned out to be incorrect or misleading, a user may want Anthropic to know about it. Anthropic provides a control for signaling that an individual Claude response fell short: the thumbs down button. Using it on a response lets Anthropic know that this particular response was unhelpful.